A good result for only one `relay.anthropic.com` hostname doesn't pass the forward proxy check on a Claude Enterprise MCP tunnel client. There are two such hostnames, and both must show the HTTP forward proxy named in a `path` line and `OK` at the start of the `auth` line. If either falls short, don't move on: correct the cause and rerun the check. Since `auth` is what tests the connection, expect `SKIP` at the front of the `path` lines whenever you read this output from the client's `doctor` command.